**WSL stopped working in Claude Desktop after we restricted folders. Related?**

*I'm new to admin work. Our owner picked "Allow only the folders on the list" yesterday, and now WSL is blocked. One listed folder also never showed up on my PC. Did we break something?*

Nothing is broken; both are expected. Limiting workspace folders in Organization settings > Capabilities, a beta control for Enterprise plan owners that needs Claude Desktop 4.29.0 or later, blocks WSL and localhost SSH. As for the absent folder, putting a path on the allowed list doesn't make it exist. Claude Desktop doesn't create missing folders, so if the listed folder isn't on your computer, it has to be created some other way.